# Troubleshooting: "I Can't Get Into the Claude Science I Used to Run"

**Situation.** You used to start Claude Science with the `claude-science` command on a Linux server, or you have a browser bookmark for it that begins with `http://localhost`, and you no longer have access.

**Identify the product.** Both details point to the Claude Science desktop app, a separate application that ran on your own computer or on a Linux server. The word "desktop" can mislead people who ran it on a server, but the Linux server version launched with `claude-science` belongs to that app. The browser address is a second clue: an address on your own computer starting with `http://localhost` means the old app, whereas the current Claude Science, which is part of Claude, opens at claude.ai.

**Check the date.** The Claude Science desktop app has closed. Access ended on December 16, 2026, and Enterprise access ended later, on January 8, 2027. If the date that applies to you has passed, your access to the app has ended.

**What to do.** Go to claude.ai/move-claude-science. That page lets former users of the desktop app add a copy of their app work to Claude, and it offers answers about moving.

**If you are on a Team or Enterprise plan.** An admin may need to allow the move first. When you can't add your work, ask an admin whether it has been allowed for your organization.